# Troubleshooting a Zoom App That Will Not Start

The zoom-apps-sdk skill, part of the partner-built Zoom plugin in Anthropic's knowledge-work-plugins repository, describes four early failures in Zoom Apps, which are web apps that run inside the Zoom client. Each has a recognizable symptom.

**The panel is blank and no error appears.** The app's domain is not whitelisted, and Zoom will not load an app until it is. In Zoom Marketplace, open the app, go to the Feature tab, find Add Allow List under Zoom App, and enter the domain: the production domain for a live app, or the ngrok domain during development.

**A SyntaxError appears in Zoom's embedded browser.** The SDK's CDN script already defines `window.zoomSdk` as a global, so declaring that name again breaks the page. Pick another name:

```javascript
// WRONG
let zoomSdk = null;
zoomSdk = window.zoomSdk;

// CORRECT
let sdk = window.zoomSdk;
```

Only the CDN approach has this problem. With NPM, `import zoomSdk from '@zoom/appssdk';` produces a module-scoped variable that conflicts with nothing.

**`sdk.config()` throws in a regular browser.** This is expected, since the SDK functions only inside the Zoom client. Outside it, `window.zoomSdk` exists but the `config()` call raises an error. The skill advises always catching the error with try/catch, showing a fallback UI, and adding a 3-second timeout in case the SDK hangs.

**One capability fails silently or throws.** An OAuth scope is probably missing, because the skill names both outcomes as the result of a missing scope. Add it in Marketplace under the app's Scopes tab. Users have to re-authorize the app after new scopes are added.